**The two phases of a deferred tool in the Claude API**

On Claude models with preserved thinking, a prefix check guards each request: changing the system prompt, the tools or an earlier message can make later thinking invalid, and the request can then get a 400 error. A tool declared with `defer_loading: true` passes through two phases under this check.

*Before any reference.* The tool sits in `tools`, but Claude's context doesn't include it and the prefix check skips it. You can add it, rewrite its definition or delete it, and none of that is a change.

*After the first reference.* Once a message or a tool search result refers to the tool, adding, updating or removing it in `tools` is a change.

An application that knows its whole tool set on day one can use this to release tools gradually. It declares every tool on the first request, defers those meant for later, and appends a system message after the newest user message when one should become available:

```json
{
  "role": "system",
  "content": [
    {
      "type": "tool_addition",
      "tool": { "type": "tool_reference", "name": "book_flight" }
    }
  ]
}
```

A `tool_removal` block that names the tool withdraws it. Both by-name operations are in beta and work with either `inline-tools-2026-09-15` or `mid-conversation-tool-changes-2026-07-01`, depending on what your platform takes. Putting a complete definition inside `tool_addition` is different and requires `inline-tools-2026-09-15`.

Two limits concern the flag itself. Switching `defer_loading` from on to off, or the reverse, is treated as an edit to `tools`, so it can't serve as the way to reveal a tool. At least one tool must also stay non-deferred, because a request that defers all of them can be rejected with a 400 error that names `defer_loading`.